**A 503 that calls for waiting a few minutes**

During a Friday deploy, Sanjay's pipeline at a language-learning app stops at the step that uploads lesson-writing instructions to Claude. The reply is HTTP 503, and a teammate suggests repackaging the files in case something in them is broken.

The step calls `POST /v1/skills`, the Claude API endpoint that creates a Skill from uploaded files. Sanjay reads `error.details.error_code` in the response body and finds `cmek_context_unavailable`. This code means the workspace's encryption settings could not be read, so the request was refused. The remedy is to retry in a few minutes. He leaves the files alone and changes the pipeline so that this code triggers a wait of several minutes before another attempt. The similarly named codes `cmek_key_disabled` and `cmek_key_network_blocked` are separate errors that arrive with HTTP 400.